**`CRYPT_E_NO_REVOCATION_CHECK` and `CRYPT_E_REVOCATION_OFFLINE` when installing Claude Code**

`CRYPT_E_NO_REVOCATION_CHECK (0x80092012)` and `CRYPT_E_REVOCATION_OFFLINE (0x80092013)` are errors that curl can report while you install Claude Code on Windows. Both mean that curl did reach the server, but your network blocked the certificate revocation lookup, the check for whether the server's certificate has been revoked. Corporate firewalls commonly block this lookup, so these errors often appear on company networks.